**Q: How do I change or wipe the description on a Claude API service account? Any length limit?**

Use the optional `description` body parameter of Update Service Account, `POST /v1/organizations/service_accounts/{service_account_id}`, in the Claude API. It takes a string or null, and the maximum length is 2000. There are three cases. Sending a string replaces the existing description. Leaving the parameter out keeps the description as it is. Sending `null` clears it:

```json
{
  "description": null
}
```

A cleared description is stored as an empty string, not as null. The request needs an OAuth access token with the `org:admin` scope (Admin API keys are not accepted), and the account must not be archived.